# Migration notes: replacing a named forced tool call when moving from Claude Opus 5 to Claude Sonnet 5.6

A travel app calls the Claude Messages API from the Python SDK. On Claude Opus 5 it sends `tool_choice={"type": "tool", "name": "get_weather"}`. The `tool` type leaves Claude a single path: it must call the named tool, and both other tools and a reply without a tool call are ruled out.

That setting can't carry over. Claude Sonnet 5.6 rejects the `tool` type with a 400 error, whatever the thinking settings. So do Claude Sonnet 5.5, Claude Opus 5.6 and 5.5, Claude Fable 5.2 and 5.1, and Claude Mythos 5.2 and 5.1.

**Step 1: use `auto`.** Every model accepts it, and it gives Claude room to think or explain before a call.

**Step 2: name the tool in the `user` message.**

```python
client = anthropic.Anthropic()

response = client.messages.create(
    model="claude-sonnet-5-6",
    max_tokens=1024,
    tools=[{
        "name": "get_weather",
        "description": "Get the current weather in a given location",
        "input_schema": {
            "type": "object",
            "properties": {"location": {"type": "string"}},
            "required": ["location"],
        },
    }],
    tool_choice={"type": "auto"},
    messages=[{
        "role": "user",
        "content": "What's the weather like in London? Use the get_weather tool in your response.",
    }],
)

print(response)
```

**Step 3: confirm that a call happened.** The message asks for the tool but doesn't guarantee its use. Claude Sonnet 5.6 might answer directly, so the app looks for a `tool_use` block, the content block that carries a call's `id`, `name` and `input`, and handles the case where none exists.

**Step 4: search the whole `content` array.** The forced response on Claude Opus 5 started with the `tool_use` block. Under `auto`, Claude Sonnet 5.6 often comments on what it's doing first, so a `text` block can come before the call.